Overnight, a streaming video company's code scanner sends thousands of source files to Claude Mythos 5 (`claude-mythos-5`), a model open only to organizations verified through Anthropic's verification programs. The developer who maintains it estimates monthly spend in a spreadsheet with two numbers typed in by hand: $10 per million input tokens and $50 per million output tokens. Now the team wants to weigh cheaper ways to run the job, and the spreadsheet has no rows for them.

Claude Platform's Pricing page, at https://platform.claude.com/docs/en/about-claude/pricing, carries the full price list, with batch discounts and prompt caching rates included. For Claude Mythos 5, the Batch API takes 50% off input and output. A 5m cache write costs $12.50 per million tokens, a 1h cache write $20, and a cache read $1. Cache read rates differ by model, so the developer should look up each candidate model there.